**I assumed the trial protocol skill in Claude for Healthcare was only for drug studies. Would it be useless for a device?**

It handles devices too. The `clinical-trial-protocol` skill, which the Claude for Healthcare plugin lists for pharma users, is described in the plugin's README as generating "FDA/NIH-compliant clinical trial protocols for devices or drugs." That compliance wording is the README's own description of the skill. The same README marks the whole plugin, from Anthropic's anthropics/healthcare repository, as experimental: it is under active development, provided as-is for evaluation against test or sandbox systems, and not validated for clinical use.